**Why a resumed Claude Code teammate has no custom instructions**

A teammate in a Claude Code agent team that comes back after being stopped with only the team-essential tools, and none of its custom instructions, may have a definition file in an untrusted folder. This can happen even if you trusted a parent directory, because a parent's trust dialog doesn't cover it. Definitions in `.claude/agents/` are subject to the check, whether that directory belongs to the project or to an `--add-dir` directory. The sending agent's tool result reports the cause:

```text
Its agent definition was not restored: the folder its definition file came from is not trusted (source: projectSettings), so the teammate is running with the team-essential tools and no custom instructions.
```